**Design note: batching policy for a file-editing agent on Claude**

*Context.* Our agent uses custom tools to read and write files through the Claude Messages API. Claude can request several tools in one turn, and we want wide batches for reads without breaking writes that depend on one another.

*Prompting.* Default prompting may give too little parallelism, and weak prompting is a known cause of missing parallel calls. We add a `<use_parallel_tool_calls>` block to the system prompt that tells Claude to invoke all relevant tools simultaneously for independent operations and to err toward maximizing parallel calls. To cut down on batches that mix dependent steps, we also add: "Only batch tool calls that are independent of each other."

*Execution.* The API leaves ordering to us. Batches containing writes run one call at a time and end at the first failure, and each unrun call gets a `tool_result` with `is_error: true`. Read batches run concurrently. If a concurrent call fails because its prerequisite was still incomplete, we pass back the natural error text with `is_error: true`, and Claude reissues that call next turn.

*Future tools.* Should we add the computer use or browser use tool, the sequential, stop-on-first-failure path becomes mandatory for their batches.

*Slow tools.* Async tools, an optional feature for slow custom tools, would change the result format slightly. The first `tool_result` block of every call still goes into one shared user message, while a running call's subsequent blocks arrive in later messages.